**Is there a way to give Claude a new tool, or take one away, partway through a chat?**

*My app has modes, and I'd like the available tools to follow the mode. I was told the tool list is locked once a Claude API conversation starts, unless I accept a cache miss.*

That holds for edits to the `tools` parameter, which invalidate the whole prompt cache. The Claude API also has a beta feature called mid-conversation tool changes, which lets your application add and remove tools between turns while the cached prompt prefix stays valid. A mode switch is a natural use. The feature needs a beta header, `inline-tools-2026-09-15` or `mid-conversation-tool-changes-2026-07-01`, and a supported model such as Claude Opus 5.6. Claude Sonnet 5 does not support it.